# Glossary: message provenance in the TypeScript Agent SDK

**`SDKMessageOrigin`.** The type that describes the provenance of a user-role message. Its `kind` is one of `human`, `channel`, `peer`, `task-notification`, `coordinator`, `auto-continuation` or `unclassified`.

**`origin`.** The field that holds an `SDKMessageOrigin`. It appears on `SDKUserMessage`. The `SDKResultMessage` for a turn also carries it, with the value Claude Code assigned, which lets an application tell what triggered the turn.

**`channel`.** A message arriving on a channel. Its `server` field names the MCP server that the message came from.

**`peer`.** A message from another Claude Code agent. The sender can be an in-process teammate or subagent, or a cross-session peer, meaning another of your Claude Code sessions. The desktop app declares this kind when it relays such messages between your sessions. Your own application shouldn't use it to pass along another agent's output, and sets `isSynthetic` and `client_composed` on the message instead.

**`coordinator`.** A message from a team coordinator in an agent team.

**`auto-continuation`.** A synthetic turn injected when the session continues without fresh user input. A command result that triggers a follow-up prompt is one example.

**`unclassified`.** A message marked as not coming from the user, such as an `SDKUserMessage` that you send with `isSynthetic: true`. This kind requires Claude Code v2.1.223 or later.

**`human` and `task-notification`.** Direct input from the end user, and a delivery that arrives without a fresh user prompt, respectively. These are the two kinds that an application can set itself, the second only with `subkind: "scheduled-trigger"` for a scheduled run that it declares.